**Clicking the right mouse button through the beta Messages API**

For a right-button click, the beta Messages API's computer toolset accepts either an explicit target or none. With an (x, y) pixel coordinate, the click happens at that point. Without `coordinate`, it happens wherever the cursor is at the moment. This behavior belongs to the action named `right_click`, and the Claude API reference defines its input under the name `BetaComputerRightClickInput`.

```
name: "right_click"
input: BetaComputerRightClickInput
```